**`connect: no route to host` in a background session**

`connect: no route to host` can appear in a Claude Code background session on macOS 15 and later when the session lacks Local Network permission, even though the same command works in your terminal. If macOS asks for permission to find devices on local networks, click **Allow**. Then have that session run the command again. Background sessions are full Claude Code conversations that run without a terminal attached, managed from agent view (`claude agents`), which is in research preview.